Managing a WorkOS workspace from inside a Claude conversation, using ordinary sentences, is possible through an integration that WorkOS itself offers. A request such as looking up an organization is handled through the API behind the WorkOS Dashboard, since both rely on that same API. The integration is the official WorkOS connector, which has its own listing in the Claude marketplace.